`DIV0` and `DIV0NULL` are the two safe-division functions given in the Snowflake dialect notes of the `data-context-extractor` example skill, from the `data` plugin in anthropics/knowledge-work-plugins. The notes say that `DIV0(a, b)` returns 0 and that `DIV0NULL(a, b)` returns NULL. The example's orders reference file for the fictional ShopCo puts the first one to use when computing a weekly return rate:

```sql
DIV0(SUM(CASE WHEN return_amount > 0 THEN 1 ELSE 0 END), COUNT(*)) AS return_rate
```